The Google Workspace connectors link Claude to Gmail, Google Calendar, and Google Drive. Once they are connected, Claude can search and send emails, manage a calendar, work with documents, and save files inside the conversation. They are available for all users on Claude and Claude Desktop. Team and Enterprise plans add one step: an Owner or Primary Owner must enable the connectors at the organization level before individual users can authenticate with Google.